The treasurer of a housing co-op asks its volunteer developer a simple question: if the members' assistant starts opening city council pages, what new line appears on the bill? The developer assumes each page retrieval has its own fee.

With the web fetch tool on the Claude API, there is no such line. Web fetch retrieves the full content of webpages and PDF documents, and it comes at no additional cost. The co-op pays standard token prices for the fetched content that becomes part of the conversation context, and nothing per fetch.

The budget therefore depends on how much text the council pages contain, not on a retrieval charge. If the developer later moves the work from regular Messages API requests to the Message Batches API, web fetch tool calls are priced the same there.